`client.beta.agents.versions.list` lists the versions of a Claude Managed Agents agent in the Ruby SDK's beta namespace. It takes the agent ID, and chaining `auto_paging_each` runs a block for all versions. Each item exposes `version` and an `updated_at` timestamp, which `.iso8601` formats for printing.

```ruby
client.beta.agents.versions.list(agent.id).auto_paging_each do |version|
  puts "Version #{version.version}: #{version.updated_at.iso8601}"
end
```